An employee at a software company complains that he cannot list his Claude artifact again, and the help desk wonders whether an admin blocked it. The Compliance API activity feed, `GET /v1/compliance/activities`, records that kind of action as `claude_artifact_listing_lock_updated`. The activity appears when an organization admin locks an artifact as unlisted, which stops its owner from listing it again, and also when the admin removes that lock.

Filtering on `activity_types[]=claude_artifact_listing_lock_updated`, the help desk finds the artifact by `claude_artifact_id` and reads `action`, which is `locked`, `unlocked` or `unspecified`. The technician should not tell the employee that his colleagues have been shut out. A listing lock leaves unchanged who can open the artifact.